**Claude Tag memory limits take effect after a delay**

Claude Tag's limits on memory don't apply immediately in two situations: when a public Slack channel becomes private, and when a guest joins a channel. The limits take hold once Claude has received the change from Slack and finished processing it. Until both steps are complete, Claude can keep following the earlier rules for that channel's memory.